**Skill freshness in a Claude Tag analytics agent**

A skill is a markdown file containing natural language instructions, along with files that Claude can reference when needed. Teams use skills to teach Claude to carry out a task in line with their own style and requirements. For an analytics agent, skills record things such as which tables to use, so they describe data models that keep changing.

Anthropic's data team, writing in August 2026 about its Slack analytics agent built on Claude Tag, advised refreshing skills as often as the data models themselves. Those models can change several times a day: a column is renamed, a metric definition is corrected, or a table is deprecated. Each such change has to reach a skill file in relatively short order. The team put the risk this way: "If Claude is reading last Tuesday's copy of the skill, it gives last Tuesday's wrong answer with full confidence."

Slack makes the problem worse, according to the team. A person viewing a dashboard has trend lines and associated metrics that support a "sniff test." A person in Slack may get only a data point or two, and is likely to accept a confidently wrong answer if the data isn't something they look at regularly.

The team's remedy was to handle skill files as served content, refreshed continuously, rather than as something shipped once and forgotten. It called this the single most important architectural decision it made. The mechanism is simple. The skill files are markdown on disk in the data repo's `skills/` directory. Claude Tag's runtime mounts that directory and re-reads it for every conversation, and the agent reads the files the same way it reads any project file.